Nadia runs a small set of Linux workstations, some using apt and some using dnf. She removed the Claude Code package from one of them and later noticed that its repository file was still sitting under `/etc`. Uninstalling Claude Code with these package managers has two parts: the package and the repository configuration.

On machines with apt, she removes the package, then the source list and the keyring file:

```bash
sudo apt remove claude-code
sudo rm /etc/apt/sources.list.d/claude-code.list /etc/apt/keyrings/claude-code.asc
```

On machines with dnf, she removes the package and the repo file:

```bash
sudo dnf remove claude-code
sudo rm /etc/yum.repos.d/claude-code.repo
```

These commands apply where Claude Code was installed through apt or dnf. An installation made with the native installer or npm follows different steps.